During a slow data migration, a database administrator wants Claude to see the progress messages as they appear, line by line, while the job is still going. Pasting chunks of the log into the conversation every few minutes is the chore she hopes to avoid.

Claude Code's Monitor tool is built for this. Monitor runs a command in the background and feeds each output line back to Claude. Because the lines come back one at a time from a command that keeps running, Claude can watch logs and status as they change.

Anthropic's changelog adds that Monitor is supported on Amazon Bedrock, Google Cloud, and Microsoft Foundry, and with telemetry or nonessential traffic disabled, provided she runs Claude Code 2.1.310 or later.